# Decision guide: which call fits, V2 session function or `query()`?

This guide is for maintainers of TypeScript Agent SDK code that uses the V2 session API, an experimental interface last included in Agent SDK 0.2.x.

**First question: which SDK version is installed?** From 0.3.142 on, the three `unstable_v2_*` functions are gone and `query()`, the V1 API, is the supported route. The V2 column below matters only on 0.2.x.

| Need | V2 call (0.2.x only) | Returns | With `query()` |
|---|---|---|---|
| One question, no session to maintain | `unstable_v2_prompt(prompt, options)` | `Promise<SDKResultMessage>` | Pass a string `prompt` |
| A new conversation with several turns | `unstable_v2_createSession(options)` | `SDKSession` | Pass an `AsyncIterable<SDKUserMessage>` |
| Continuing an existing session by ID | `unstable_v2_resumeSession(sessionId, options)` | `SDKSession` | Set `options.resume` |

In each V2 function, `options` holds a `model` string and supports additional options. The `prompt` and `sessionId` arguments are strings. After `unstable_v2_resumeSession(sessionId!, { model: "claude-opus-4-7" })`, the returned session takes new messages through `send()` and delivers responses through `stream()`, so a follow-up can refer to earlier turns.

The equivalent resume in V1 is a single call:

```typescript
import { query } from "@anthropic-ai/claude-agent-sdk";

const resumedQuery = query({
  prompt: "What number did I ask you to remember?",
  options: { model: "claude-opus-4-7", resume: sessionId }
});
```

**Second question: does the feature exist in V2 at all?** V2 didn't cover everything that V1 does. Two needs call for the V1 SDK even in a project pinned to 0.2.x: session forking, which uses the `forkSession` option, and some advanced streaming input patterns.